**Customer-managed encryption keys and Claude Tag credential and rule events**

A customer-managed encryption key reduces the detail in the Activity Feed events for Claude Tag credentials and rules, where a rule is a domain entry or the hosts and paths that get a Bundle credential. If the organization uses such a key, or couldn't be checked for one, the events keep their IDs but leave out details of the change. Fields such as `updated_fields`, `hosts`, and `methods` are empty, whatever the change was. The Claude Tag API is in beta for Claude Enterprise organizations only.